**Where PHI must not be entered in Claude Desktop**

Protected health information (PHI) has to stay out of any Claude Desktop session whose inference provider is Claude Platform on AWS or Claude Models on Google Cloud (Anthropic managed). The rule holds even when an organization has HIPAA readiness enabled. The reason is contractual scope: these two providers fall outside Anthropic's Business Associate Agreement, known as the BAA.